A QA tester for a language school's Android app has two bug reports open. One student is turned away when entering a lesson, and another gets in but has no picture and no sound where he expects it. The Android Meeting SDK lifecycle guide in the Zoom plugin, a partner-built plugin in Anthropic's knowledge-work-plugins repository, lists a failure domain that fits each. According to the guide, join/start parameter mismatches involve the meeting number, passcode or meeting type. Device/media state mismatches involve permissions, audio route or camera availability. For the first report, the tester compares the meeting number, passcode and meeting type that the app sent with the intended ones. For the second, she checks the phone's permissions, its audio route and whether the camera is available.